**Q: My colleague insists we have to expose our discovery endpoint publicly before the Claude API will trust our tokens. The keys are already public. Is she right?**

Exposing discovery isn't required. Workload Identity Federation has a mode for an identity provider whose discovery document is missing or internal-only while its JWKS (the public key set) is publicly reachable. Register the issuer with this `jwks` value instead of `discovery`:

```json
{ "type": "explicit_url", "url": "https://..." }
```

Anthropic fetches the keys straight from `url` and never connects to `issuer_url`. The issuer URL still matters as a string, because the JWT's `iss` claim must equal it byte for byte. Confirm that the JWKS endpoint is reachable on port 443.